For a project's usage to be attributed to your Marketplace subscription, and for its requests to work at all, the project needs a pair of services when it calls Claude Models on Google Cloud (Anthropic managed). Attribution is the role of `anthropic-managed-claude.cloudpartnerservices.goog`. Serving the API and defining the IAM permissions is the role of `claude.googleapis.com`, without which calls fail. The requirement is per project, so enabling them on one project doesn't cover another.